**Code review by committee: can one Claude Managed Agents reviewer give me several separate opinions on a pull request?**

Yes. In a Claude Managed Agents multiagent session (beta), the lead agent has a roster, which is the list of agents it may delegate to, and one rostered agent can be spawned many times. Define a single read-only reviewer, add its ID to the roster once, and have the lead send the same review brief to several reviewer threads. Each thread is context-isolated with its own conversation history, so the passes are independent even though they come from one agent definition. The reviewer's `description` can advertise this use with a line such as "Spawn several on the same change for independent reviews." The lead then de-duplicates the findings and checks each against the code.